The double account check applies when a logged-in user adds Sign in with Claude (beta). The first check happens as the form arrives: the account ID in the form must match the account logged in to this browser's session. The server then stores the session's account ID alongside `state`, `nonce`, and the code verifier. The second check comes before Step 3, the code exchange, and confirms that the stored account is still the one logged in. If it isn't, or nobody is logged in, redirect to an error page without exchanging the code.